Every chat with a hotel chain's concierge bot starts with the same long system prompt and the same tool definitions, and the Claude API bill shows those tokens being charged again on each call.

Prompt caching is the lever for this pattern, and it lowers spend without lowering output quality. Begin with automatic caching. Add an explicit breakpoint, a marker placed at the end of the static prefix, in either of two cases: many independent conversations share that prefix, or the layers of the prefix change at different rates. The concierge bot meets the first condition, since thousands of unrelated guests share one prompt and tool set.

When measuring the change, warm the cache first. Run the sample sequentially and measure from the second request on; otherwise the 1.25x cache writes dominate and the saving looks like a regression.